**Worked example: how a test becomes "passing" in the Long-Horizon Coding Agent Demo**

In the archived Long-Horizon Coding Agent Demo (`anthropics/riv2025-long-horizon-coding-agent-demo`, built for AWS re:Invent 2025), the agent records test status in `tests.json`. According to the project's ONBOARDING.md guide, it cannot self-report a pass. The function `_validate_test_result_modification()` in `src/security.py` enforces every result.

Consider a frontend test.

1. The agent runs `playwright-test.cjs`, which captures a screenshot and console log into `screenshots/`.
2. Suppose the agent goes straight to the Edit tool to mark the test passing, without reading the screenshot. The hook returns a deny response with an explanation.
3. The agent uses `Read` on the artifact files, and `track_screenshot_read()` tracks those reads.
4. Only now can the agent use Edit to mark the test passing in `tests.json`.

A backend test follows the same order with a different runner. `backend-verify.cjs` shells out to `curl` or `aws` CLI commands and writes `-result.txt` and `-console.txt` files to `screenshots/`. The agent must read those files before it edits the status.

The most recent successful run recorded in the guide, issue #22, ended with 54/54 tests passing: 3 shared, 7 infrastructure, 6 backend and 38 frontend. The guide's author judged frontend the most thoroughly tested area and called shared and infrastructure under-tested. The author also observed that the agent, whose model the guide lists as `us.anthropic.claude-opus-4-6-v1`, tends to write more frontend tests when given freedom.